An analyst tracks prospective investments in several lists that her firm keeps in Affinity. She has found a new company to add, and she would like to check how the right list is set up without leaving her conversation with Claude.

The Affinity plugin for Claude includes seven tools named for lists. Two refer to lists themselves: `get_lists` and `get_list_info`. Two refer to a list's fields: `get_list_fields` and `get_list_field_dropdown_options`. Three refer to entries: `get_list_entries`, `get_single_list_entry` and `create_list_entry`. Six of the seven begin with `get_`. The seventh, `create_list_entry`, is one of the plugin's three create tools, and its name matches the analyst's task of adding a company. The plugin's marketplace listing describes updating records as deals progress as one of its uses.